**`cachePoint` in the tools list**

A `cachePoint` entry at the end of the `tools` list caches tool definitions for Claude on Amazon Bedrock. Prompt caching stores the work done on whatever precedes the cache point, so the entry is appended after the `toolSpec` items. In Python:

```python
tools = [
  {"toolSpec": add_duration_to_datetime_schema},
  {"toolSpec": get_current_datetime_schema},
  {"cachePoint": {"type": "default"}}
]
```

The variables `add_duration_to_datetime_schema` and `get_current_datetime_schema` hold the two tool schemas, and both definitions are covered.